**Q: Once a customer starts a Zoom Cobrowse session, what ties the agent to that particular session? I don't see how the two sides find each other.**

A session PIN links them. In the Cobrowse SDK example from the Zoom plugin in Anthropic's knowledge-work-plugins repository, `startSession()` returns a session object, and the page displays its `session.pin` value to the customer:

```javascript
const session = await cobrowse.startSession();

// Display PIN to customer
alert(`Your session PIN: ${session.pin}`);
```

Here `cobrowse` is the `ZoomCobrowse` object created on the customer's page with an SDK Key and a JWT. That same PIN goes into the URL that the agent uses to join, `https://cobrowse.zoom.us/agent?pin={PIN}`, in place of `{PIN}`. The agent loads this URL in an iframe.